**Q: We open a new chat most mornings. Will overdue RFQs still show up if I don't attach anything, and when does the clock actually start?**

They should show up. In the Claude for Manufacturing plugin, the customer-inquiry-intake skill has staleness checked every time it or `rfq-to-quote` runs. An inquiry is stale when the customer has not replied within the set interval. The check reads `stale_after` from the Open work page, which is how a new chat can surface stale inquiries with nothing attached. The clock starts at `questions_sent_at`, when the questions went out. If no send was recorded, the clock starts at `received_at` instead, and the skill says that it did so.